A help desk manager at a public health agency has been keeping a paper list of rollout tasks for Claude for Government, ticking off the email domain, the organization, the seats and the sign-in rule. She wants confirmation from the system itself before announcing the launch. The tenant setup wizard provides it in its last step, the Finish step, which shows a live readiness checklist. Because the wizard reads the live state of the tenant, the checklist reflects the current configuration, unlike ticks made on paper last week. While required steps remain incomplete, she can open the wizard from the **Resume setup** banner at the top of the tenant admin pages. One item needs her own attention: **Connect single sign-on** isn't a required step, but members can't sign in until it is connected.